In one logged chat, a garden center's Claude-powered plant advisor took a customer's fern for a succulent in its second reply. Its next five replies gave tidy, consistent succulent care tips. The team's scoring script, which marks each reply separately, passed five of six.

This is the pitfall of per-turn grading in an eval, where each assistant turn of a multi-turn conversation is judged independently. A turn can look fine on its own yet be downstream of an earlier wrong turn. The grader calls it "good" although the conversation failed, as it did for the fern's owner.

The other options are grading the final response only or grading the trajectory as a whole. The recommended default for a Claude app is to grade the conversation outcome unless per-turn scores are explicitly wanted. Here that means checking whether the customer ended up with correct fern care.